# Running a prompt with `query()` and starting early with `startup()`

The TypeScript Agent SDK (`@anthropic-ai/claude-agent-sdk`) drives Claude Code through a CLI subprocess, and `query()` is its primary function. The function receives one object with two fields. The first, `prompt`, is either a plain `string` or an `AsyncIterable<SDKUserMessage>`; the iterable form is for streaming mode. The second, `options`, is an optional configuration object of type `Options`.

Calling `query()` gives back a `Query` object. `Query` extends `AsyncGenerator<SDKMessage, void>` and adds further methods, so an application reads messages with `for await` as they arrive:

```typescript
import { query } from "@anthropic-ai/claude-agent-sdk";

for await (const message of query({
  prompt: "What files are here?",
  options: { maxTurns: 3 },
})) {
  console.log(message);
}
```

Before a prompt can run, the subprocess has to be spawned and has to finish its initialize handshake. The `startup()` function does both ahead of time, while no prompt exists yet. It yields a `WarmQuery`, a handle that accepts a prompt later and writes it to a process that is already ready. The first query therefore doesn't pay for spawn and initialization inline.

The usual pattern is to call `startup()` early, such as on application boot, and to call `.query()` on the handle when the prompt arrives:

```typescript
import { startup } from "@anthropic-ai/claude-agent-sdk";

const warm = await startup({ options: { maxTurns: 3 } });

for await (const message of warm.query("What files are here?")) {
  console.log(message);
}
```

In this version the options go to `startup()` and the prompt goes to `warm.query()`, which keeps subprocess spawn and initialization out of the critical path.